Getting from an inbound deal document to a one-page screening memo takes four steps in the workflow that Anthropic wrote for private equity deal flow. Claude first extracts the deal facts, then screens them against the fund's criteria, then gives a quick assessment, and finally outputs the memo. This sequence is the workflow of the deal-screening skill, which is part of the private-equity vertical plugin in the anthropics/financial-services repository.